**Q:** New here. Do I have to install something to use Claude Science, and am I tied to one machine while a long job runs?

**A:** There's nothing to install. Claude Science (beta) is now part of Claude, where it works alongside the chats, skills, and connectors you already have. Code runs in the cloud by default, and work you do in Claude follows you from one computer to the next.

Long jobs don't keep you at your desk either. You can start one on your server or cluster, then check on it from the Claude mobile app. On Team and Enterprise, your admin may need to turn on some of these features, and some aren't available to every organization.